**When a saved Claude Code environment opens as Limited or Full**

An environment dialog in Claude Code can show **Limited** or **Full** for a cloud environment you saved under another name, with no change to the hosts its sessions reach. If it shows **Full**, the environment may have been saved as **Custom** with a bare `*` in its domain list. **Limited** with your own **Allowed domains** entries and your **Allow package managers** choice is how any other **Custom** environment appears. **Limited** with **Allow package managers** checked is what an environment saved as **Trusted** shows.